The Pursuit plugin for Claude, which serves sellers to the public sector, lists 24 tools on its marketplace page. Five of them are search and query tools: `search-entities`, `search-contacts`, `search-documents`, `search-api` and `query-graphql`. Three more are retrieval tools whose names begin with `get-`, namely `get-document`, `get-entity-research` and `get-radar-profile`.